A literature-review assistant reasons well about each paper, but it keeps making more searches than the job warrants. Its developer has been lowering the reasoning depth to shorten runs, though careful reading is the product's selling point.

Claude's Messages API separates these two concerns. The effort parameter controls how deeply Claude reasons about each step, which is depth. A task budget controls how much total work Claude does across an agentic loop, which is breadth. They are complementary, and both sit in `output_config`, as in this Python value:

```python
output_config = {
    "effort": "high",
    "task_budget": {"type": "tokens", "total": 64000},
}
```

With this setting, Claude Opus 5.6 reasons at `high` effort while pacing the overall review against an advisory 64,000 tokens. Task budgets are in beta and require the `task-budgets-2026-03-13` header.